**Q: Claude already has a built-in `dataviz` skill. My understanding is that it still applies to normal charts, and that claude-tag-oncall's charts reference only overrides it for its own figures. Correct?**

Yes. The built-in `dataviz` skill still governs form and colour for ordinary charts. The charts reference in Anthropic's claude-tag-oncall plugin fixes three shapes (the time chart, the volume graph and the ingress/egress graph), and for those three it wins wherever the two differ. The reasoning is that a chart in an incident thread is "evidence, not decoration", so every incident should get the same readable pictures. A third set of rules also applies: the skill that loaded the reference still decides whether, where and how a figure posts. One example is the "Only what's important" test in `incident-investigate`.